**Q: What's the best metric for throughput when the autoscaling orchestrator starts our Claude Code runners on demand?**

Use this counter from the orchestrator:

```text
claude_code_self_hosted_orchestrator_spawn_hooks_total{result="ok"}
```

In a Claude Code self-hosted environment (public beta on Team and Enterprise plans), the on-demand orchestrator is the optional process that starts runners as sessions queue. It is long-lived, so its counter stays meaningful under `rate()`. The counter increments once for each successful `spawn-runner` hook.

It counts hook invocations, which is different from counting sessions. Pre-warming and repeated spawns for the same session both make it diverge from the session count, so don't read it as an exact number of sessions. The series exists only on environments that run the on-demand orchestrator.